For agentic coding and knowledge work that runs a long time, Anthropic released a model on December 21, 2026, priced at $4 USD for each million input tokens and $20 USD for each million output tokens. A request with one million tokens in and one million out would therefore total $24 USD at those rates. That model is Claude Opus 5.6, identified in the Claude API as `claude-opus-5-6`.